`ANTHROPIC_API_KEY` has to be unset in a terminal where you authenticate to a self-hosted Claude Managed Agents server with a single sign-on token. The token itself goes into `ANTHROPIC_AUTH_TOKEN`:

```bash
unset ANTHROPIC_API_KEY
export ANTHROPIC_AUTH_TOKEN="your-token"
```

That terminal must also point at your self-hosted server, since the request that pauses an agent is sent there. The pause request builds its URL from `$ANTHROPIC_BASE_URL`.